# Troubleshooting Get Plugin Marketplace requests

This entry covers `GET /v1/organizations/plugin_marketplaces/{marketplace_id}`, the Claude API endpoint that retrieves one plugin marketplace. It is part of the Plugins API, which is limited to Claude Enterprise organizations and excludes Claude Platform (Claude Console) organizations and those with HIPAA readiness enabled.

### A 400 after adding `organization_id`

The `organization_id` query parameter takes either an organization's UUID or its `org_`-prefixed ID. A value in neither format, such as an organization's display name, is answered with a 400.

### A 404 with a well-formed `organization_id`

Three causes are worth checking:

1. The named organization is not a child of the key's parent organization.
2. The Plugins API is not available for the named organization.
3. The key cannot read other organizations. That ability belongs only to a `read:org_audit` or `read:compliance_org_data` key created for all of a parent's linked organizations. Every other key may send just its own organization's ID.

### The key has no organization of its own

Confirm that the request includes `organization_id`. A key of this kind must pass it every time.

### The request sends no version or beta header

The header `anthropic-beta: ce-plugins-2026-09-01` is optional. When it is absent, `anthropic-version` must be present.

### Several tools are calling the Plugins API at once

The rate limit is 300 requests per minute, counted for the organization in which the key was created, or for the parent organization when the key has none of its own. All Plugins API `GET` and validation requests draw on that same allowance, so traffic to other Plugins API endpoints reduces what is left for this one.